# Self-Check: Predict the Outcome of an Inference Hooks Deny

Each scenario involves an AI security server, the service that Inference hooks (Claude Enterprise only) ask for verdicts. In all four, the server answers HTTP 200 with `"action": "deny"`.

**1. The body's `reference_id` is `scan result (card found)`.**
The deny stands. Spaces and parentheses are outside `[A-Za-z0-9._:/-]`, so Anthropic silently drops the field and honors the `action`. The value is also a poor design, because `reference_id` should be an opaque identifier of at most 50 characters with no request content or personal data. A valid one is recorded on the `inference_hooks_request_denied` compliance activity and is never shown to the end user.

**2. The `deny_reason` is a 2,000-character policy excerpt.**
The deny stands here too. The reason is truncated to its 500-character limit.

**3. A response has delivered a paragraph of text, and a tool call frame then asks about three tool calls.**
None of the three runs. The response ends with the error that a denied prompt produces, including the `deny_reason`. The paragraph stays, since text delivered before the first tool call is not taken back. The verdict body and its rules are the same as for a prompt, and an `allow` would have let the calls run and the response continue.

**4. A member uploads a document, and the server denies the file frame for it.**
The upload is refused: Anthropic does not store the file or pass that copy to Claude. Two cautions apply. Text that the app reads itself and sends with the message might not be stopped, and the member might never see the `deny_reason`. An `allow`, in the same verdict body format, would have let the file proceed.